Identical session-creation code can pick up different agent configurations on different days in Claude Managed Agents. When only an ID such as `agent="agent_abc123"` is given, the session gets whichever version is latest at creation time, so an update in between changes the result. Reproducible runs need the number stated explicitly, as this Python SDK call does:

```python
session = client.beta.sessions.create(
    agent={"type": "agent", "id": "agent_abc123", "version": 5},
    environment_id=environment_id,
)
```

The field doing the pinning is the optional agent `version`.